# Briefing: Local Cowork and Claude Code Sessions in the Compliance API

**What was announced.** On August 11, 2026, Anthropic published a changelog entry titled "Compliance teams can now get transcripts of sessions on people's own machines." It announced that the Compliance API returns transcripts of Cowork and Claude Code sessions that run on users' own machines. A transcript here is the record of one such session.

**Status and audience.** The capability was released in beta, for Enterprise organizations. Anthropic filed the entry under the Desktop surface and tagged it for the Security and Legal departments.

**Why it matters to a compliance team.** In Anthropic's words, these sessions "can now be part of your audit process, with some exceptions." The qualifier belongs to the claim: Anthropic did not describe the coverage as complete, and the changelog entry does not spell out what the exceptions are.

**What the API can do.** Three operations apply to Cowork and Claude Code sessions on users' machines:

- Listing sessions across the organization.
- Fetching the metadata of a single session.
- Pulling the transcript of a single session.

**Credentials.** All three operations work with the Compliance Access Key that the organization already has. Anthropic's wording is "with your existing Compliance Access Key," so the key in use for the Compliance API is also the one used for these sessions.